A buyer in a hurry wants to copy a document out of a long reply and email it to a vendor. The reply also contains working notes, and she needs to know exactly where the sendable part starts and stops.

The Claude for Manufacturing plugin settles this with its outbound document check: every outbound document is emitted between explicit delimiters, and nothing internal goes inside them. A customer quote looks like this:

```
=== CUSTOMER QUOTE — SENDABLE ===
…
=== END ===
```

A supplier RFQ (request for quotation) package, which is what the buyer needs, looks like this:

```
=== SUPPLIER RFQ PACKAGE — SENDABLE ===
…
=== END ===
```

These are the two documents the plugin produces that leave the plant. She copies what lies between the opening marker and `=== END ===`, and leaves the rest.